Printing the unclaimed and unacknowledged item counts for a self-hosted Claude Managed Agents environment (beta) takes a few lines of Python. Create a client in your monitoring tooling, away from the worker host and using the organization API key, then pass the environment's ID as the first argument. The result exposes the counts as `stats.depth` and `stats.pending`. The method that fetches them is `client.beta.environments.work.stats()`:

```python
import os

import anthropic

client = anthropic.Anthropic()
environment_id = os.environ["ANTHROPIC_ENVIRONMENT_ID"]

stats = client.beta.environments.work.stats(environment_id)
print(f"depth={stats.depth} pending={stats.pending}")
```